`/v1/environments`, `/v1/vaults` and `/v1/memory_stores` follow an identical route pattern on Claude Platform on AWS, and their IAM action names come from it.

| Request | Verb |
| --- | --- |
| `POST` on the collection | Create |
| `GET` on the collection | List |
| `GET /{id}` | Get |
| `POST /{id}` | Update |
| `POST /{id}/archive` | Archive |
| `DELETE /{id}` | Delete |

Joining verb and resource gives `CreateEnvironment`, `ListVaults`, `ArchiveMemoryStore` or `DeleteVault`. Archive and Delete are distinct actions.